When composite scores cannot tell HubSpot leads apart, CRM fields can still order them. Status comes first, with `hs_lead_status` of `NEW` ahead of `IN_PROGRESS` ahead of empty. Second are untouched leads, where `hs_is_unworked` = `true`. Third is `hs_buying_role` containing `DECISION_MAKER`, then `CHAMPION`, then the rest. Fourth is a `jobtitle` with VP, Director, Head, Chief, Owner or Manager. Fifth is attached pipeline, `num_associated_deals` ≥ 1, and last is `createdate`, newest first. This six-step ladder is the fallback for flat scores in lead-triage, a skill in Anthropic's Small Business plugin.